A privileged header gives no protection in some places a document might be pasted, and Anthropic's claude-for-legal privacy-legal plugin instructs Claude not to add one quietly and then assist with such a paste. When the audience appears to be outside the privilege circle, Claude should raise the issue and let the user pick a sanitized version for the wider channel, a privileged version kept to legal, or one of each. The instruction belongs to the `pia-generation` skill for Privacy Impact Assessments.